Whenever the C# code of an auction house's lot-description tool derives a variant of its Claude client, a helper re-enters the secret, the server address and the custom headers by hand. The developer fears that starting from fresh settings would lose them.

With the C# SDK v13 (Claude API version `2026-10-21`), `WithOptions` already carries them over. This method makes a copy of a client using a modifier you supply. When the modifier passes no credential, the copy keeps the original's credential, `BaseUrl` and `ExtraHeaders`, even if the modifier returns a new `ClientOptions`.

The helper can drop its re-entry logic and set only what differs. One consequence deserves attention: returning new `ClientOptions` doesn't produce a copy stripped of those values. To give the copy a different credential, pass one in the modifier, and it replaces the client's. Cloud platform clients ignore an `ApiKey` or `AuthToken` set that way.